**"Claude Refund Request" in the support messenger**

"Claude Refund Request" is the support messenger option for requesting a refund on a paid Claude plan, for payments that the Terms of Service define as refundable. To use it:

1. Log in and click your initials or name in the lower left corner.
2. Select "Get help," which opens the messenger on the right side of the window.
3. Click "Send us a message."
4. Click "Accept," then "Claude Refund Request."
5. Select your refund reason.
6. Follow the prompts to check eligibility.
7. If eligible, continue in the messenger to cancel and refund the plan.